SEP-2085, "Governance Succession and Amendment Procedures," is a Process proposal for the Model Context Protocol (MCP) project, created on 2025-12-05 and now in Final status. In deciding how a departing Lead Maintainer should be replaced, it considered an open election and rejected the idea, judging that an election could be disruptive and slow during critical transition periods. Successors are appointed instead: by the remaining Lead Maintainers, or by the Core Maintainers if none remain. As a Final SEP, it is a historical record of the accepted design and does not reflect later changes.